Opus support for structured outputs spans seven model IDs. Structured outputs are the stable Claude Platform feature that makes a response follow a JSON schema included in the request. The supported Opus models are:

- `claude-opus-5-6`
- `claude-opus-5-5`
- `claude-opus-5`
- `claude-opus-4-8`
- `claude-opus-4-7`
- `claude-opus-4-6`
- `claude-opus-4-5-20251101`

Only the last ID in this list carries a date suffix.